**Choosing context tools by the problem an agent has**

An agent can face a window swollen with tool output, a conversation that grows long in general, or knowledge that must outlast the session, and it may face several of these together. On the Claude API, the first two are in-window problems, handled by tool-result clearing and compaction respectively. The third calls for moving information out of the window, which the memory tool does. Picking one does not rule out the others: all three can be active at once, and a workload needs only those that match its real bottlenecks.